`ANTHROPIC_BEDROCK_SERVICE_TIER` is an environment variable added in Claude Code 2.1.122. It selects a Bedrock service tier and accepts one of three values: `default`, `flex` or `priority`. Claude Code sends the chosen tier as the `X-Amzn-Bedrock-Service-Tier` header. This setting selects the `flex` tier:

```bash
ANTHROPIC_BEDROCK_SERVICE_TIER=flex
```